Complex analytical tasks that benefit from structured thinking are the ones where Anthropic says it helps to have an AI model reason through the problem in steps first and answer afterward. The prompt writer asks for that reasoning as part of the request. In the claude.com article "Best practices for prompt engineering for 2026," Anthropic refers to this advanced method as chain of thought prompting, abbreviated CoT.